**Sharing a general-purpose skill beyond one team**

Some Claude Code skills have little to do with any single project and would help people well outside the team that wrote them. Committing such a skill to one repository reaches the people who clone that repo, but a wider audience calls for a package built to move custom functionality between teams and projects. In Claude Code that package is a plugin, and it is the best fit for skills of this kind.